**`source` objects compared: `base64` and `url`**

The `source` object of an image block describes how a picture is supplied to the Claude Messages API, and its fields depend on the source type. Anthropic's Python vision example builds one of each kind:

```python
# base64
{"type": "base64", "media_type": image_media_type, "data": image_data}

# url
{"type": "url", "url": "https://platform.claude.com/docs/images/vision-example.jpg"}
```

The `base64` form has three fields: `type`, `media_type` and `data`. Here `image_media_type` is `"image/jpeg"` and `image_data` is the encoded image string. The `url` form has just two fields, `type` and `url`.